For a Linux transcription bot to join external Zoom meetings, the Zoom plugin for Claude (partner-built, in anthropics/knowledge-work-plugins) has the developer call Zoom's REST API with a bearer access token:

```bash
curl -X POST "https://api.zoom.us/v2/users/{userId}/token?type=obf&ttl=7200" \
  -H "Authorization: Bearer YOUR_ACCESS_TOKEN"
```

Here `{userId}` and `YOUR_ACCESS_TOKEN` are placeholders to fill in, while the query parameters are `type=obf` and `ttl=7200`. What this call obtains is the OBF token, as shown in Step 1 of the plugin's "Transcription Bot (Linux)" guide.